An operations manager wants an agent answering incidents in her team's chat and needs to know what to buy and whom to ask. Sachin Malhotra's August 18, 2026 article on Anthropic's CI on-call agent lists the steps for building a similar one with Claude Tag. First, the organization needs a Claude Team or Claude Enterprise plan. Next, the organization owner adds Claude to the on-call Slack channel via Claude Tag. The owner also has to help connect Claude in that channel to the appropriate connectors and the GitHub repo, and set up Claude Code Remote. Finally, Claude is added to the incident channel and instructed to monitor for incidents and immediately triage. Because two of these steps require the organization owner, a manager without that role has to involve the person who holds it.